**Q: What branching do I need in Python to stitch a resumed Claude stream back onto the first part?**

Three branches cover it. `partial` is everything received before the interruption, `saved` is `partial` without its last word, `gap` is the space or line break before that removed word, and `rest` is the text from the resumed Messages API stream:

```python
if not rest:
    reply = partial
elif rest[0].isspace() or rest[0] in ".,;:!?)":
    reply = saved + rest
else:
    reply = saved + gap + rest
```

An empty `rest` falls back to the untrimmed `partial`. A `rest` that opens with whitespace or one of those punctuation marks attaches directly. Anything else gets `gap` put back. Redraw the user's screen from `reply` afterward. The approach suits languages with spaces between words, and resuming this way is text-only on Claude 4.6 and later models.